**When does a Claude Tag Bundle refresh the repo names it has saved?**

*Reads show current GitHub names, so I take it the Bundle's own record is always current too?*

Those are different things. In the Claude Tag API (beta, Claude Enterprise organizations only), a Bundle stores each repository's name as it stood at the most recent change to the list containing it. This stored name influences whether the API accepts a former name.

Some requests leave stored names alone. One is a request that changes nothing. Another is a request that only removes entries, under either of two conditions: your organization stores data outside the US, or it uses, might use, or couldn't be checked for a customer-managed encryption key (CMEK).